**Three warning signs of a low `task_budget`**

`task_budget` tells Claude how many tokens an agentic loop may use (Messages API beta, header `task-budgets-2026-03-13`). When the number is clearly insufficient, such as 20,000 tokens for a multihour agentic coding task, a supported model like Claude Opus 5.6 might avoid beginning work it cannot complete. The signs are:

* declining to attempt the task at all
* scoping it down aggressively
* stopping early with a partial result

Increase the budget first, and debug other parameters only afterward.